# Decision guide: where a session runs in Claude Code 2.1.347

Some features in version 2.1.347 of Anthropic's Claude Code depend on where the session runs. Find the case that matches yours.

**If you work on macOS, Linux or WSL,** a new check refuses to `rm` your home folder, the whole disk or a top-level system folder, scripts included. Don't count on it with a temporary config folder, where it does not apply.

**If you want Claude Desktop and sign in with an API key or a Console account,** use `/desktop` or `claude --desktop`, both added for those sign-ins. You will be asked before `/desktop` copies your session over.

**If you need long-running tool calls,** known as MCP tasks, the release added them in forks and in subagents in VS Code and Claude Desktop. Both apps also have them on Bedrock, Vertex and Foundry. Set `CLAUDE_CODE_DISABLE_MCP_TASKS=1` if you don't want them.

**If you operate self-hosted runners,** note that the `rm` check does not apply there either. You can rotate a secret with no restart, because the orchestrator picks up the new one from `--environment-secret-file`. For monitoring, Linux runners gained a low-memory log warning and two `/metrics` gauges, and `GET /healthz` reports `connected` and `last_error` to show why a runner isn't polling.

**If you are an Owner on a Team or Enterprise plan** and use Claude Code on the web, a new setting turns off personal cloud environments. Members are then limited to environments shared with the organization when they start a new session.